Rate limits, error codes, and setting values stay the same whether you call the Claude Tag API directly or manage Claude Tag through Terraform. One thing the Anthropic provider takes off your hands is the beta opt-in. The API is in beta and limited to Claude Enterprise organizations, and the provider sends the header for you. That header's value is `experimental-claude-tag-2026-10-21`.